**Our staging environment calls the Claude API and production runs on Google Cloud. Do I need two model allowlists for compaction with preserved thinking?**

One list covers both. Claude Models on Google Cloud (Google managed) supports this beta feature, where thinking in turns kept after an API-written summary can stay valid, on exactly the models that the Claude API does. Both offer it through the Messages API. The nine models are Claude Haiku 5.5, Claude Sonnet 5.5, Claude Sonnet 5.6, Claude Opus 5.5, Claude Opus 5.6, Claude Mythos 5.1, Claude Mythos 5.2, Claude Fable 5.1 and Claude Fable 5.2.

You would need a shorter list for Amazon Bedrock, Claude Platform on AWS or Microsoft Foundry (hosted on Azure). The required beta header is `compact-2026-09-04`.